**Q: I asked Claude Code for my orders with `claude -p` and `--allowedTools mcp__authtest__get_my_orders`. I got a message about needing to sign in "again", and no orders. I never signed in to that server. What's wrong?**

Nothing is wrong. That's the expected result on a lazy-auth MCP server, which lets public tools run freely and refuses protected ones such as `get_my_orders` until you sign in. When Claude Code calls the protected tool without being signed in to the server, the tool result Claude receives is this text instead of order data:

```
MCP server "authtest" needs you to sign in again (run /mcp to re-authenticate)
```

Here `authtest` is the name you gave the server when adding it. To sign in from Claude Code, start an interactive session and run `/mcp`.